**Q: For the "Your Work Through the Lens" exercise, can I just rate my poetry as a whole?**

No, the exercise works piece by piece. "Your Work Through the Lens," from the Creative Value Lens lesson in Claude Academy's AI Fluency for Creative Work course, has you choose three real pieces of your own work. For each one, you rate Expression (the experience it produces), Connection (the relationship it facilitates), and Distinctiveness (what makes it unlike any other work), then say why. Your reasons need to be specific to that piece and not to the category it belongs to. A claim about what poems generally do won't serve as the justification for one poem's rating.